**I've maintained a Claude Code plugin with a `commands/` folder for a while. My understanding is that the layout is still acceptable for existing plugins but not the pick for new ones. Yes?**

Yes. The `/plugin-dev:create-plugin` command in plugin-dev says to prefer `skills/<name>/SKILL.md` for new plugins and to use `commands/` only when maintaining an existing plugin that already has that layout. When Claude does write a legacy command file, it is markdown with frontmatter that includes a clear description and argument-hint. The allowed-tools list is kept to the minimum necessary, the instructions are written for Claude and not to the user, and the file provides usage examples and tips.